**Q: Our Claude Mythos 5 integration has no refusal handling and never needed any. Can we leave it like that on Claude Mythos 5.1?**

No, add the handling before you switch. Claude Mythos 5 (`claude-mythos-5`), the successor to the invitation-only `claude-mythos-preview`, ran no safety classifiers. For that reason `stop_reason: "refusal"` does not occur on it, and your code got by without a check.

Claude Mythos 5.1 (`claude-mythos-5-1`) is different: it runs safeguards that depend on the access program. A Claude API response from it can therefore end in a refusal, reported in the `stop_reason` field that says why generation stopped. Code calling Claude Mythos 5.1 needs a branch for `stop_reason: "refusal"`.